**Checks that the administrator must confirm in configuration**

Most of an authorization server's checks on workload authorization grants, such as those on `typ`, `exp`, `jti`, and `resource`, go untried by the operator of a self-hosted Claude Managed Agents deployment, so they have to be confirmed in the configuration. The signature check must reject any grant or client assertion that is self-signed. What the operator's tests do cover is `agent_id` and `scope`, where the expected errors are `invalid_grant` and `invalid_scope`.